# From event type to resource: dispatching in a Managed Agents webhook handler

A notification from Claude Managed Agents tells a server that something happened and names the resource involved. It says nothing more: the payload consists of an event type and resource IDs. A handler that needs the resource's current state uses the ID to fetch it.

Which field holds the ID depends on the type, found in `data.type`:

| `data.type` | ID field | Example action |
|---|---|---|
| `session.status_idled` | `data.session_id` | Retrieve the session and notify its user |
| `vault_credential.refresh_failed` | `data.vault_credential_id` | Alert on-call |

In a Flask application that uses the Anthropic Python SDK, the table becomes a `match` statement, placed third among four stages:

```python
@app.route("/webhook", methods=["POST"])
def webhook():
    # 1. verify
    try:
        event = client.beta.webhooks.unwrap(
            request.get_data(as_text=True),
            headers=dict(request.headers),
        )
    except Exception:
        return "invalid signature", 400

    # 2. dedupe
    if event.id in seen_event_ids:
        return "", 204
    seen_event_ids.add(event.id)

    # 3. dispatch
    data = event.data
    match data.type:
        case "session.status_idled":
            session = client.beta.sessions.retrieve(data.session_id)
            notify_user(session)
        case "vault_credential.refresh_failed":
            alert_oncall(data.vault_credential_id)

    # 4. acknowledge
    return "", 204
```

The names `seen_event_ids`, `notify_user` and `alert_oncall` stand for application code. Dispatch comes after two exits. A request that makes `client.beta.webhooks.unwrap()` raise an exception leaves with a 400, and an event whose ID was already processed leaves with a 204. Only a verified, first-seen event reaches the `match`.

In the session branch, `notify_user` receives the object returned by `client.beta.sessions.retrieve()`, because the delivery itself did not contain the session. The final line answers with an empty body and status 204.